**Q: What's the least I have to build to make my own skill for Claude?**

A folder with a `SKILL.md` file in it is enough. The file starts with YAML frontmatter, the block between the `---` lines, and continues with markdown holding the instructions, examples and guidelines that Claude follows when the skill is active. The template-skill in Anthropic's anthropics/skills repository is a starting point, and the README shows this form:

```markdown
---
name: my-skill-name
description: A clear description of what this skill does and when to use it
---

# My Skill Name

[Add your instructions here that Claude will follow when this skill is active]

## Examples
- Example usage 1
- Example usage 2

## Guidelines
- Guideline 1
- Guideline 2
```